**Q: I'm reviewing a PR on the Anthropic SDK for Java that uses an API response without checking it. Should I at least suggest a check for robustness?**

No. REVIEW.md in anthropics/anthropic-sdk-java tells reviewers not to report a missing runtime check of an API response, a missing runtime type check of input the caller's types cover, or missing client-side validation. It adds: "Don't suggest one as an idiom or for robustness." There are two exceptions. One is a value that decides a security or permission question. The other is reading into an error body that may not be an object, where that read would otherwise throw, though the fields it reads still pass through as-is. Reviewers also leave unreported what an application can do to its own process, credentials or telemetry.